**Making a preference carry across all Word conversations with Claude**

A preference that should hold in each new conversation in Word can be saved once instead of retyped. The place for it is Settings in the sidebar of the Claude for Word add-in (Pro, Max, Team, and Enterprise plans), in the field named Instructions. Someone who also uses Claude in Excel or PowerPoint should note that those apps keep their own Instructions, and text saved in Word affects Word only.